A print-on-demand shop's release checklist has a line reading "order key verified", ticked automatically whenever the upload of the key for Claude's Slack access returns without an error.

That tick claims too much. The upload creates a credential on a Claude Tag Bundle through the Claude Tag API, a beta for Claude Enterprise organizations only. The API stores the secret but makes no trial call to the order service, so a mistyped or revoked key can still produce a normal response with a fresh `apc_` ID.

The checklist needs a separate, real test. After creating the credential, wait about a minute. Then go to a Slack channel where the Bundle is attached and ask Claude to do something with the order service, such as looking up a recent order. Only that request exercises the secret against the service.